**Running both sides in `modernize-verify`**

`/code-modernization:modernize-verify`, from the Code Modernization plugin, runs both the legacy code and the new code on each fresh input, meaning each input invented for the check that development did not use. For an uplift, a move to a newer version of the same technology, the two sides are the old and the new runtime, run with the same driver and flags. They are never run while the test suite is running. The old side is built from a scratch copy of `legacy/$system` and never inside that folder.